**An old SDK in the image stops a keyless worker**

A sandbox that is given its session's secret and no environment key can still fail at once if the SDK worker in it predates secret-only operation. In self-hosted Claude Managed Agents (beta), such a worker exits with an error before any tool call runs. To authenticate with nothing but the work item's secret, the worker needs at least the version listed for its language:

- Go SDK: 1.72.0
- Python SDK: 1.5.0
- TypeScript SDK: 0.125.0